**We both sell and buy. My understanding is that picking "both" in the Commercial Counsel plugin builds the two playbooks in a single pass. Correct?**

Not quite. When you pick both sides in the claude-for-legal Commercial Counsel plugin, setup builds the sales-side playbook (where you are the vendor) first. You build the purchasing-side playbook (where you are the customer) afterward by running:

```
/commercial-legal:cold-start-interview --side purchasing
```

Your configuration holds the two playbooks in parallel. The plugin's review skills check which side applies before they read the playbook.